When products that someone wants to compare are spread over several websites, Claude in Chrome can be used to make the comparison. Claude Academy treats this as a personal task, tagging it Personal, and gives it 15 minutes. On the page at academy.claude.com/use-cases, the example goes by the title "Compare products across sites".